**Planning a Zoom integration with the plan-zoom-integration skill**

Anthropic's knowledge-work-plugins repository on GitHub contains a partner-built Zoom plugin, a Claude plugin for planning, building, and debugging Zoom integrations. One of its skills, plan-zoom-integration, takes an idea for a Zoom integration and turns it into an implementation plan covering architecture, auth, and delivery milestones. A skill here is a `SKILL.md` file of instructions for Claude. This one is intended for situations that call for a practical build plan, a phased delivery sequence, a risk list, and a recommendation about the next step.

The skill's workflow has six steps. Claude begins by capturing the target user flow and the success criteria. It then chooses the correct Zoom surface and the supporting services, and after that defines the auth requirements, scopes, and account assumptions. The fourth step divides the implementation into phases, the fifth calls out hard risks early, and the sixth closes the plan with the smallest deliverable that proves the architecture.

The skill names the phases for the fourth step. There are four of them, given in this order: prototype, core integration, reliability, and launch.

The finished plan has five parts. It opens with an architecture summary, followed by the Zoom products and APIs that the build requires. An auth and scope checklist comes third, and the delivery phases come fourth. The last part gathers the risks, the open questions, and the immediate next action. These parts track the workflow closely: the checklist corresponds to the step on auth and scopes, and the delivery phases correspond to the step that splits up the implementation.